**Q: I want to pull up one Jira Cloud ticket, see everything that changed on it, and maybe stash some custom JSON on it for my own tool. Which endpoints handle those jobs?**

Read the issue with `GET /rest/api/3/issue/{keyOrId}`, which takes the parameters `fields`, `expand` and `properties`. Its history comes from `GET /rest/api/3/issue/{keyOrId}/changelog`, which is paged and serves as an alternative to `expand=changelog`.

For your own data, use entity properties, which the `jira-api` skill's endpoint reference in Anthropic's anthropics/claude-tag-plugins repository describes as arbitrary JSON attached to the issue. `GET /rest/api/3/issue/{keyOrId}/properties` lists them. A single property is read, written or deleted with GET, PUT or DELETE on `/rest/api/3/issue/{keyOrId}/properties/{key}`.